Outstanding calls are the only ones a client answers when it replays Claude Managed Agents event history after a reconnect. Because `events.list()` returns the full history of the session, earlier calls show up again during the replay. Two kinds must not be started: a call that already has a result in the history, and a call that the client's own record shows it started. The remaining calls get answered. Sessions that use async tools have their own reconnect guidance.